Sending "allow" for a custom tool call in Claude Managed Agents (beta) is not yet the moment to execute it: the confirmation may sit in a queue and be dropped. A C# client therefore stores the call under its ID and waits for the stream to show that the server processed the confirmation. That signal is a `BetaManagedAgentsUserToolConfirmationEvent` with a non-null `ProcessedAt` and an "allow" result. The call leaves the dictionary, looked up by `echo.ToolUseID`, before your own `Run` helper starts it.

```csharp
approved[call.ID] = call; // when you approve

// later, for a streamed event e
if (e.Value is BetaManagedAgentsUserToolConfirmationEvent echo && echo.ProcessedAt != null
    && approved.Remove(echo.ToolUseID, out var confirmed) && echo.Result == "allow")
    await Run(confirmed);
```